Language Patterns is the section of Brand Voice guidelines drawn from transcripts, and the plugin's confidence scoring guide rates it by how widely a pattern is observed. A pattern is High confidence when observed in 5+ calls across multiple speakers. It is Medium when observed in 3-4 calls or when it comes from a single top performer, and Low when observed in 1-2 calls only. Brand Voice is a Tribe AI plugin for Claude Cowork that generates brand guidelines.